# Two views of engineering productivity: Boris Cherny and Niklas Gustavsson

Boris Cherny, creator of Claude Code at Anthropic, interviewed Niklas Gustavsson, Spotify's Chief Architect and VP of Engineering, for the series "Office Hours with Boris Cherny". The two largely agreed, but Cherny spoke in general terms while Gustavsson spoke from what one company had seen.

## On where productivity comes from

Cherny held that in engineering, productivity is always about investing in infrastructure and making it better and better, and that working more hours is not the answer.

Gustavsson named specific foundations. His one piece of advice for CTOs and VPs of engineering was not to ignore investments in test automation, verification and standardization. "You need to have the same engineering practices that we had before," he said. Those practices might look different with agents as a new actor in the code base, and he limited the claim with the words "At least that's been the case in our environment."

## On what has changed and what it costs

Cherny stressed the size of the gains. Back in the day, he said, a big win for a developer-productivity effort was a few percentage points, if a team was lucky enough to measure it. People were now seeing many dozens or hundreds of percentage points, and they wanted to attribute the improvement by finding out how many tokens and hours it took and what the productive output was.

Gustavsson pointed to another cost. Spotify's speed had improved significantly with quality metrics staying neutral, but only through investment in test automation, and he expected reliability investment to have to continue.